A contributor adds one import line to a low-level utility in the Anthropic SDK for TypeScript, and the Bedrock and Vertex packages stop building even though he never opened them. The explanation is a link in the layout of the anthropic-sdk-typescript repository: every `packages/*/src/internal` is a symlink to `src/internal`, so each platform package shares that code.

For that reason, code in `src/internal/` can't import from `src/resources/` or `src/lib/`. If it does, the platform packages fail to build. His new line pulled something from `src/lib/`, so he has to remove it.

Small building blocks that he may need are already nearby. The hand-written primitives in `src/internal/utils/` are `backoff`, `async-queue`, `promise` and `abort`.